**Choosing line weight and corners for a mod's box**

To frame a `Box` element in the terminal, a Claude Code mod (a plugin that draws from a `ui.render` hook) picks a look and sets the matching `borderStyle` name. Thick lines like `┏━━┓` come from `'bold'`, and double lines like `╔══╗` come from `'double'`. Thin lines have two corner shapes: square corners, `┌──┐`, are `'single'`, and rounded corners, `╭──╮`, are `'round'`. The name `'rounded'` isn't valid and yields no border.

```js
borderStyle: 'bold'
```